Moving an agent from a Claude 4.6 model to a Claude 4.7 model raises one fixed input cost from 244 tokens to 325 tokens, a difference of 81. That cost belongs to the definition of the bash tool, which lets Claude ask an application to run shell commands. The lower figure covers Claude 4.6 and earlier models, while the higher one covers Claude 4.7 and later as well as Claude Mythos Preview. Neither figure includes the per-model tool use system prompt, which is added whenever any tool is present.